**Q: I typed `@src/components` in Claude Code expecting it to load every component file into the chat. It didn't seem to have their code. Bug?**

That's the intended behavior. In Claude Code, an `@` reference to a directory gives Claude the directory's file listing, and the contents of those files aren't part of it. It suits questions about layout:

```text
What's the structure of @src/components?
```

To include actual code, reference the files themselves. A single message can carry several file references, such as "@file1.js and @file2.js". Each file's content is included when it fits the Read tool's token limit, 25,000 tokens by default, and text files over 256KB are left out.